Mechanics at a garage chain stand beside open hoods waiting for a Claude API fault-code assistant. Their developer has no patience for a list of suggestions and wants the work done.

Telling `/claude-api latency-optimize` to "make it faster", in any wording, counts as a request for changes. The subcommand reads the code and timing logs, finds where the time goes, and then edits the working tree without asking whether to. The edits are uncommitted and made one at a time or each as its own patch, so each can be reverted alone.

Money is the exception. A change that costs money is proposed with its price and is not written in until the developer has chosen a cost limit that covers it. Billed timing runs and commits each need their own yes, and an edit remains a proposal until it is measured.